# Configuration review: an identity provider payload for Claude Desktop on 3P with Amazon Bedrock

An administrator submitted this `.mobileconfig` draft for Claude Desktop on 3P (Claude Desktop using third-party inference). The goal is identity provider sign-in with Okta, which needs Claude Desktop 2.7032.0 or later.

```xml
<key>inferenceProvider</key>
<string>bedrock</string>
<key>inferenceBedrockRegion</key>
<string>us-west-2</string>
<key>inferenceIdpOidc</key>
<string>{"issuer":"https://YOUR_ORG.okta.com","clientId":"YOUR_CLIENT_ID","redirectPort":53180}</string>
```

**Comment 1: the proxy URL is missing.** `inferenceBedrockBaseUrl` is required and has to point to your proxy. Amazon Bedrock endpoints reject identity-provider tokens, and a VPC endpoint is no exception. If no proxy exists, drop this approach and use in-app AWS sign-in.

**Comment 2: set the credential kind.** Add `inferenceCredentialKind` with the value `external-idp`. The in-app configuration window labels it **Identity provider sign-in (OIDC)** under **Credential kind**.

**Comment 3: there is no model list.** The app doesn't discover models under this approach, so `inferenceModels` must name the IDs.

The keys to add:

```xml
<key>inferenceBedrockBaseUrl</key>
<string>https://bedrock-proxy.example.corp</string>
<key>inferenceCredentialKind</key>
<string>external-idp</string>
<key>inferenceModels</key>
<string>["us.anthropic.claude-sonnet-5"]</string>
```

**Comment 4: confirm which token the proxy validates.** As written, the payload leaves the default in place, so the proxy receives the OIDC ID token. The proxy must check that the token's `aud` (audience) claim is the `clientId` given in `inferenceIdpOidc`. If the proxy validates OAuth access tokens instead, add `bearerTokenType` and `scopes` to `inferenceIdpOidc`.